**`Esc` and `Ctrl+C` during Claude Code voice dictation**

`Esc` and `Ctrl+C` each cancel a voice dictation in Claude Code instead of finalizing it, as long as no panel, question, or permission prompt is open. On either keypress, Claude Code stops the microphone, discards the transcript, and restores the prompt to what it held before the recording started. A prompt that the user edited or submitted during the recording stays as the user left it.